**`/claude-api managed-agents-onboard`**

`/claude-api managed-agents-onboard` was added in two forms in Claude Code 2.1.290 (October 5, 2026). Given a URL, it sets up the Managed Agents pattern that the page describes as `ant apply` files. Given a quickstart name, it builds that Console quickstart template, such as `deep-researcher`, with the `ant` CLI.

```text
/claude-api managed-agents-onboard <url>
/claude-api managed-agents-onboard <quickstart-name>
```